**Worst case, editing an earlier message just makes the request a cache miss, right? I'm on Claude Fable 5.2.**

The cost is higher than that. Claude Fable 5.2 has preserved thinking, so the Claude API runs a prefix check on thinking blocks you return, comparing the `system`, `tools` and messages that precede each block. It resembles prompt caching, with one difference: a change makes thinking invalid instead of only missing the cache.

The damage has limits. Only the thinking that already follows the changed content becomes invalid. Blocks located before the edit remain valid, and so does whatever thinking Claude generates after you make the change.